# Access Transparency on Claude Platform on AWS

Access Transparency gives an organization an audit record of human views of its covered content by Anthropic personnel. On Claude Platform on AWS, one way it becomes active is by attaching a customer-managed encryption key (CMEK) to a workspace.

Two conditions come before the key. The Compliance API should be on, and Anthropic should have approved the organization for Access Transparency. Lacking either one, the organization risks having Anthropic refuse the attachment.

Enabling the Compliance API on this platform begins in the AWS Console. From there, a user signs in to the Claude Console with the Admin role, opens the Compliance page at https://platform.claude.com/data-controls/compliance, and turns on the **Compliance API** toggle. IAM controls the two operations through separate actions:

| Operation | IAM action |
| --- | --- |
| Changing the toggle | `UpdateComplianceSettings` |
| Reading the Activity Feed | `ListComplianceActivities` |

The `AnthropicFullAccess` policy contains both actions.

Attaching the key then turns on Access Transparency for that single workspace, the same scope that applies on Claude Platform and on Claude Models on Google Cloud (Anthropic managed). Claude Enterprise differs: there the key enables it organization-wide, with claude.ai content excluded. Other organizations sharing a parent organization are unaffected by the attachment. An organization that carries customer traffic while offering Enterprise Frontier Safeguards follows its own rule first, with enablement one workspace at a time.

Events arrive in the Compliance API Activity Feed under the activity type `anthropic_access`, and the `activity_types[]` filter selects them. Recording does not depend on the toggle. With the Compliance API off, Anthropic still records events, and they become readable when it is turned on.